**`permissions.blockReadsOutsideWorkingDirectories` and `permissions.blockWritesOutsideWorkingDirectories`**

`permissions.blockReadsOutsideWorkingDirectories` and `permissions.blockWritesOutsideWorkingDirectories` are Claude Code keys whose restrictive value is `true`. Claude Code honors that `true` from any scope, even where a managed source deployed by your organization sets `false`, which makes both keys exceptions to the rule that managed settings override everything. The version requirements differ: the reads key needs Claude Code v2.1.257 or later, and the writes key needs v2.1.314 or later.